Generating narration for a full audiobook takes a publisher's tool most of an hour. The developer wants that work to survive an API overload that lasts several minutes, but during the last one the program quit and stopped the job.

The program follows Anthropic's Python tutorial for async tools on the Claude Messages API, which raises the SDK's retries from the default of 2 to 10:

```python
client = anthropic.Anthropic(max_retries=10)
```

Those 10 retries usually take under a minute, or longer if the API says how long to wait. If the last retry fails too, or the SDK doesn't retry the error, the loop ends and the cleanup code stops the running work.

Work that has to outlast this window needs handling in the application. Catch overload and connection errors around the request. Then, while calls are still running, send the request again, with a delay between attempts and a limit on the resending.